**`deniedPluginMcpServers` in Claude Desktop**

`deniedPluginMcpServers` is a managed configuration key that lists blocked plugin MCP (Model Context Protocol) servers in Claude Desktop. It is an array of objects and first shipped in v2.16120.0 on 2026-09-29. That name is the MDM key for plist or registry deployment. The JSON form, for local-file or bootstrap remote configuration, is spelled differently: `deniedPluginServers` inside the `mcp` object, with a `serverUrl` string in each entry.

```json
{
  "mcp": {
    "deniedPluginServers": [
      {
        "serverUrl": "<string>"
      }
    ]
  }
}
```